**Q: I've just been handed the job of listing everywhere our company uses encryption, and honestly I don't know how one person gets through that many repos. Could AI agents take on some of the digging?**

Yes. What you're building is a cryptographic inventory, the starting point for a post-quantum cryptography migration. According to Anthropic's Michael Moore, writing in the December 18, 2026 article "Seven security projects for defenders to start now," AI agents can do much of the searching. They scan code and configurations for cryptographic libraries, algorithms, and certificates. Moore adds that agents can keep the inventory current as your systems change, so their role continues after the first pass. Note that his claim is "much of the searching," and the full inventory he recommends spans applications, infrastructure, and suppliers.